On each remote session that the Compliance API returns to a Claude Enterprise organization, `product_surface` names the product that created it, or is `null`. The value `cowork_remote` covers Cowork in the cloud: sessions started on claude.ai web or mobile, cloud runs of Cowork scheduled tasks, and sessions in which a chat from the unified Claude experience continues. The value `claude_tag` marks Claude Tag sessions started in Slack, and `claude_projects` marks sessions in the new projects experience. Unrecognized values should be passed through.